URL normalization is the step Claude Managed Agents (beta) applies before matching a vault credential's `mcp_server_url` to the `url` of a Model Context Protocol (MCP) server declared on the agent. Both URLs get a lowercased scheme and host, and both lose default ports and trailing slashes. As a result, host casing, a default port or a trailing slash does not prevent a match. A different path, subdomain or non-default port does prevent it.